The teaser skill in the Investment Banking plugin of Anthropic's anthropics/financial-services repository lists five trigger phrases in its description. They are "teaser", "blind teaser", "anonymous profile", "one-pager for process" and "draft teaser for sell-side". The skill that these phrases trigger drafts an anonymous one-page company summary, known as a teaser, for use in a sell-side M&A process.